The model endpoint of a Claude for M365 deployment is where the Office add-in sends the content that Claude works on. Three kinds of data go there: conversation text, attachments, and the document content that Claude is asked to work with. The deployment's configuration decides which endpoint that is. In a third-party platform deployment, it is the organization's own Vertex AI, Bedrock, Azure, or gateway endpoint.